`last_id`, passed back as `after_id`, fetches the next page of newer activities when a Compliance API Activity Feed request uses `order=asc`. During one paginated run over Security posture activities, the rest of the query stays the same. Compute `created_at.gte` (the earliest `created_at` to read) at the start of the run, in UTC and URL-encoded, then send identical filters and the same `order` on every page.

```text
page = GET /v1/compliance/activities?{query}&after_id={cursor}
cursor = page.last_id
```